The founder of a one-person home-brewing recipe app is about to hire two contractors and wants to pull daily Claude Code figures by script once they start. His Claude Console account is an individual one, and he finds that it can't produce the admin credential he read about.

That is expected: an individual Claude Console account can't create an Admin API key. The Claude Code Analytics API, which provides daily aggregated usage metrics for Claude Code users, is part of the Admin API and requires Admin API credentials.

The missing step is an organization. He first sets one up on the Organization settings page in the Claude Console, at `platform.claude.com/settings/organization`. With a Claude Console organization in place, the Admin API can be used with it, and a Console Admin API key authenticates requests to `/v1/organizations/usage_report/claude_code`.